# Decision guide: matching a request to a listener feature in the Claude Agent SDK email-agent demo

Listeners in the email-agent demo (anthropics/claude-agent-sdk-demos) are TypeScript scripts tied to one event each. The right building block depends on what the user asks for.

**The request concerns mailbox activity.** Choose `email_received` for incoming mail, `email_sent` for mail the user sends, `email_starred` or `email_archived` for those actions, and `email_labeled` for a label being added.

**The request names a time of day or week.** Choose `scheduled_time` and register a cron expression with the demo's `CronScheduler`:

```typescript
const scheduler = new CronScheduler();
await scheduler.initialize(listenersManager, [
  { listenerId: "daily_summary", cron: "0 9 * * *" },
  { listenerId: "weekly_report", cron: "0 9 * * 1" }
]);
```

The first entry runs every day at 9am, and the second runs at 9am on Mondays.

**The request needs complex analysis of an email.** Call Claude from the handler and receive a structured answer:

```typescript
const result = await context.callAgent<ResultType>({
  prompt: "Your prompt here with email content",
  schema: {
    type: "object",
    properties: {
      field: { type: "string" }
    },
    required: ["field"]
  },
  model: "haiku"
});
```

`"sonnet"` and `"opus"` are the other accepted `model` values.

**The request depends on something that is only planned.** The demo lists the following as future enhancements, so a design should not rely on them:

- custom event types beyond the six above
- conditional chaining, where one listener triggers another
- multi-condition AND/OR filters
- rate limiting for high-frequency events
- execution history or logs, and analytics
- a testing or simulation mode
- listener categories, templates or a marketplace
- a user-level management UI